"Fixed it, closing the ticket," wrote the maintainer of a shift-scheduling product for restaurants after putting Claude Sonnet 4.6 back on a set reasoning allowance. A reviewer wondered whether the app could simply stay that way.

The restored setting is extended thinking: `thinking.type` set to `"enabled"` with a fixed `budget_tokens`. Requests using it succeed on Claude Sonnet 4.6 and Claude Opus 4.6, but it is deprecated on both. It also blocks the next model upgrade, since Claude 4.7 and later models, such as Claude Opus 5.6, return a 400 error for `"enabled"`.

The migration to adaptive thinking therefore remains on the backlog. It means removing `budget_tokens`, setting `thinking.type` to `"adaptive"` and choosing `output_config.effort` from the team's own evaluations. Before moving traffic again, the team should run real scheduling requests and compare answer quality, latency and `usage.output_tokens_details.thinking_tokens` with earlier results.